While testing Claude Managed Agents (beta) on a personal machine, a Java developer may be tempted to paste an API key into a string literal. Anthropic's guidance is not to hardcode the key and to let the environment supply credentials. The developer can set `ANTHROPIC_API_KEY` or `ANTHROPIC_AUTH_TOKEN`, or sign in through `ant auth login`, and then construct the client without any key in the code.

```java
var client = AnthropicOkHttpClient.fromEnv();
```

That call, `fromEnv()` on the Anthropic Java SDK's `AnthropicOkHttpClient`, is the favored choice for local work.